The Agility CMS MCP server lets AI assistants inspect or change content models and component models, according to its Claude marketplace listing. Among its model and container tools are `get_content_models` and `get_content_model_details` for content models, and `get_component_models` and `get_component_model_details` for component models. The tool list also shows two save tools in this group, `save_component_model` and `save_container`.